**A site set its title to a short sentence telling the model to ignore its task. The API accepted my tab report without complaint. Does that text reach Claude?**

Yes. With the Claude API's browser use tool (`browser_toolset_20260801`), your application reports open tabs in a `browser_state` block, and the API turns each tab's title and URL into text that Claude reads. Both values come from the page, which makes the block a prompt-injection surface. Acceptance only means the title fit the API's length and character limits, and those are a minimum, not a defense. Screening is your job: sanitize page-supplied URLs before they go into `tabs`, and consider truncating or dropping a title that looks suspicious, like this one.